The Zoom plugin is a Claude plugin for planning, building and debugging Zoom integrations. It lives at `partner-built/zoom-plugin` in Anthropic's GitHub repository `anthropics/knowledge-work-plugins`. Its README lists four kinds of help: choosing the right Zoom surface, shaping implementations, debugging failures, and routing into the right Zoom references. The plugin is meant to do this without making the user read the whole doc tree first.